**Will shorter uploads ease rate limits?**

They will not. A team might expect that sending Claude only the newest messages each turn changes what it pays or how its rate limits apply, but both stay the same when the Messages API holds the history. Prompt caching does not switch itself on either. Selecting cache breakpoints remains the developer's job, done as it would be for ordinary requests, with the caveat that certain caching limits are different. These points all describe the `thread` field, which belongs to the beta feature named message threads.